**What is Anthropic's "Zero Trust for AI agents" guide, and can I treat it as a sign-off that my setup is secure?**

No, it isn't a sign-off. "Zero Trust for AI agents" is a guide from Anthropic that shows how to apply Zero Trust to agentic deployments while addressing current threat vectors. Anthropic describes it as a reflection of its current thinking on agent security architecture. The company offers the guide as a framework for readers to use in their own evaluation, and it states that the guide is not legal, compliance, or security assurance for any particular environment. Following its patterns therefore doesn't certify a given deployment. Judging whether the recommendations fit your systems remains your organization's job.